**`<project>/.claude/skills/<name>/` for a repository-wide Claude Code plugin**

`<project>/.claude/skills/<name>/` is where you put a Claude Code plugin that should load for everyone working in one repository. You build the layout yourself, and it must include the manifest:

```
<project>/.claude/skills/<name>/.claude-plugin/plugin.json
```

The `claude plugin init` command doesn't write here. Its target is `~/.claude/skills/`, the personal skills directory shared by all your projects on the machine. Loading from the project path isn't unconditional, as Claude Code applies conditions to plugins shared through a repository.